**Q: Claude proposed a dozen changes to one file and I only like about half. Is it all or nothing?**

You can pick. When the Claude Code VS Code extension shows a proposed edit as a diff, use the **Accept this change** and **Reject this change** buttons under a change to keep only some of them. These buttons are available in diffs with up to 100 changes. With the **New Look** setting turned on, you see the buttons on one change at first, and they move to the next change as you decide.

To rewrite a change, type directly in the diff. Keep the diff open and unsaved while you work, then click **Yes** in the chat panel to apply the edit with your adjustments, or **No** to reject it.